**`CLAUDE_CODE_ADDITIONAL_DIRECTORIES_CLAUDE_MD` in the Claude Agent SDK for TypeScript**

`CLAUDE_CODE_ADDITIONAL_DIRECTORIES_CLAUDE_MD` was the required switch for a feature added in version 0.2.20 of the Claude Agent SDK for TypeScript: loading CLAUDE.md files from the directories specified in the `additionalDirectories` option. The variable had to be set to `1`, and the place to set it was the SDK's `env` option.

```
CLAUDE_CODE_ADDITIONAL_DIRECTORIES_CLAUDE_MD=1
```